# How to review invites and join decisions with the Compliance API

The Compliance API activity feed records how people and organizations are let into an organization. These steps collect those records from `GET /v1/compliance/activities`, using the `activity_types[]` filter, which cannot be combined with `exclude_activity_types[]`.

**1. Follow the invite link.** Three types cover changes to the organization's invite link. `org_invite_link_generated` marks a link being generated, and `org_invite_link_disabled` marks it being disabled. `org_invite_link_regenerated` marks a regeneration, which also invalidates the previous link.

```
GET /v1/compliance/activities?activity_types[]=org_invite_link_generated&activity_types[]=org_invite_link_disabled&activity_types[]=org_invite_link_regenerated
```

**2. See when invites were accessed.** Filter on `org_invite_viewed` for views of a single invite; its `invite_id` is the tagged ID of the invite that was viewed. Filter on `org_invites_listed` for occasions when organization invites were listed. That activity has no `invite_id`.

**3. Collect approved join requests.** An `org_join_request_approved` activity appears when an admin approved a request to join an organization.

**4. Check organization-level join proposals separately.** A proposal for a whole organization to join a parent organization is a different matter, and its outcome is logged as `org_join_proposal_decided`. This one type covers both results: the boolean `approved` tells approval from rejection. The proposed organization is given by the optional `incoming_organization_uuid`, which events recorded before the field existed do not set. Prefer it to `incoming_organization_id`, which is deprecated.

**5. Finish paging.** A page can contain fewer than `limit` activities while `has_more` is `true`, so continue until `has_more` is `false`.